**Worked Example: One Posting, from Decision to Tracker, in Recruiter BFF**

Suppose a job seeker named Dana uses Recruiter BFF, a job search plugin from the Claude marketplace, and has found a posting that looks promising. Three of the plugin's skills, its named components for specific tasks, apply in turn, as the plugin's listing describes them.

Dana first pastes the job description and asks whether to apply. A link to the posting would serve the same purpose. This is the job of evaluate-role, which scores a single posting against Dana's background and what Dana wants. Per the listing, the match check comes before applying and includes a 1 to 5 score, the key requirements compared with the resume, and a straight apply-or-skip answer.

Assume the answer is to apply. Dana then types "review my resume," a request handled by your-materials. That skill improves job-search materials in the user's own voice. Its scope takes in resume bullets and the summary, the LinkedIn headline and About section, and written application answers, so it can also help if the application asks written questions.

After submitting, Dana says "add this to my tracker," or "I applied to X" with the details filled in. The application-tracker skill records applications in a plain CSV, a comma-separated file, in Dana's own folder. Later, asking "what's in my pipeline" prompts the same skill to report on the pipeline of tracked applications.